A contracts manager at a film production company notices that a studio's confidentiality agreement keeps its secrecy duties in force forever. She wants to know what duration is ordinary before she pushes back.

The triage-nda skill, in the Legal plugin of Anthropic's knowledge-work-plugins repository, has a term-and-duration check for non-disclosure agreements that looks at two periods. The agreement term should be reasonable for the business relationship, and 1-3 years is standard. Confidentiality survival, the time that obligations continue after termination, should also be reasonable, and 2-5 years is standard.

The skill says to avoid indefinite or perpetual confidentiality obligations. Trade secrets are the exception, since they may warrant longer protection.

A clause that binds her company forever for all information falls outside these standards, while longer protection confined to trade secrets fits the exception.